To check who owns the two OpenShell policy advisor guide files in Anthropic's claude-quickstarts `openshell-policy` quickstart, and under what terms they are distributed, there are two places to look. Next to the files in `sandbox/openshell-skills` is `LICENSE`, holding the Apache License 2.0 that covers them, and at the root of the project is `NOTICE`. The copyright, dated 2025-2026, belongs to NVIDIA CORPORATION & AFFILIATES.